**What kinds of events come back from a Managed Agents session?**

*Hi all! I'm writing a handler and would love to know what categories to expect before I start printing everything that arrives.*

Expect three categories from a Claude Managed Agents session (the feature is in beta): session events, span events, and agent events. Between them, they report the state of the session and the progress of the agent. For example, `session.status_idle` and `session.error` are session events, and `agent.message` is an agent event that carries the agent's response text. All three categories flow from the session to you, which is the opposite direction from the `user.*` and `system.message` events that your client sends.